# Decision Guide: Warmup First, or a Main Breakout?

After the guided demo in Anthropic's `agent-sdk-workshop` repository, a Python workshop on the Claude Agent SDK, the next exercises are breakouts, in which you assemble an agent from parts. The question is where to begin.

**Start with `00-warmup` if assembling an agent from parts is new to you.** This breakout, called "Warmup — The Bridge", keeps the company-briefing task and the companies that you met in the guided demo and changes only how the agent is put together. Its purpose is practice on known ground before you switch to a domain such as support or SRE. Start it like this:

```bash
./workshop breakout 00-warmup
```

**Start with `00-warmup` if you want to edit the prompt on a task you know.** The guided demo locked the system prompt in `agent.py`. The warmup exposes it as `SYSTEM_PROMPT` and invites you to rewrite it, with the briefing task still in place.

**Move on once you see the shared pattern.** The test of readiness is recognizing that the guided demo's `build_options()` and the breakouts' `_build_options()` do the same job and arrive at the same `ClaudeAgentOptions` shape, which holds the SDK options for the agent.

**Then pick one main breakout.** The choices are `chief-of-staff`, `customer-support`, `sre-agent`, `account-intelligence` and `freeform`. Someone heading for `sre-agent`, for example, can learn breakout-style assembly on company briefings first and then meet the SRE domain as the only new element.